Stephanie Arend is the Data Analytics Manager at Montgomery County Food Bank in Texas. A monthly reporting spreadsheet used to take her a week to put together. Anthropic's customer case study on the food bank says the same spreadsheet now takes 30 seconds, with Claude Fable and Claude in Excel used for the work.